**Q: My Claude API pipeline makes eight short calls instead of one long one. Short calls are cheap in time, aren't they?**

Each call pays its own startup delay, so short calls add up. The approximate equation for a task's wall-clock time is:

```
task time = calls × time to first token + output tokens ÷ output speed + everything else
```

With eight calls, time to first token (the delay between sending a request and the response starting) enters the total eight times. That product gives you two of the five ways to shorten a task: make fewer calls, or shorten the time to first token. Because the equation is first-order, use it to decide what to try first, then measure the result.